A developer who wants Claude Code to answer questions from a PostgreSQL database, or another relational database, needs a Model Context Protocol (MCP) server between Claude and the data. To keep Claude's queries from changing anything, the developer puts a read-only database user in the connection string. That string goes in the `--dsn` argument of DBHub, the MCP server distributed as the `@bytebase/dbhub` package.